**Decision Guide: Does the PopHIVE Public Health Data Plugin Fit Your Work?**

PopHIVE Public Health Data is a plugin offered through the Claude marketplace. Three questions help in judging whether it suits a given project.

**1. Is your role or task among those the listing names?**
The listing recommends the plugin for epidemiologists, for public health researchers and for policy makers. It then widens the circle to "anyone analyzing population health trends." If your work involves studying such trends, you fall within the audience that the listing describes, whatever your job title.

**2. Is your subject covered?**
The plugin draws near real-time public health data from PopHIVE dashboards. Check your topic against the areas that the listing names:

- immunizations
- respiratory diseases
- chronic conditions
- hospital capacity
- injury/overdose rates
- youth mental health trends

A policy maker interested in hospital capacity, for instance, would find that topic on the list, as would a researcher following youth mental health.

**3. Have you looked at the tools on offer?**
Five tools come with the plugin: `get_available_datasets`, `search_health_data`, `filter_data`, `compare_states` and `time_series_analysis`. These are the tools that the listing names, so compare them with the kind of analysis you have in mind.

If the role, the topic and the tool set all match your needs, the marketplace page for PopHIVE Public Health Data carries an "Add to Claude" link.